`$event->stopReason->type` decides what a PHP loop does with a `session.status_idle` event from a Claude Managed Agents stream. The value `requires_action` means the session is waiting on your code, so the loop keeps streaming and answers each call at that call's own event. Any other stop reason ends the loop, and `$stream->close()` follows.

```php
foreach ($stream as $event) {
    // handle events, answering each paused call at its own event
    if ($event->type === 'session.status_idle' && $event->stopReason->type !== 'requires_action') {
        break;
    }
}
$stream->close();
```